**`AnthropicBedrock()` without a region, and a skipped stream frame**

`AnthropicBedrock()` and `AsyncAnthropicBedrock()` raise `ValueError` at construction in the `anthropic` Python SDK 1.x when no region can be discovered; 0.x warned and fell back to `us-east-1`. Set `aws_region=` or `AWS_REGION` to the region that the deployment really uses, never a guess. Streaming changes as well: `amazon-bedrock-invocationMetrics` frames are skipped, so code that consumed them receives nothing. Both points go to the project owner.

```python
client = AnthropicBedrock(aws_region=region)   # region: the deployment's real one
```